**Is every resource on a Claude Managed Agents session a file? I was about to call `asFile()` on the whole list in Java.**

Check the kind first, because a session's resources can include GitHub repositories as well as files. The entries in `.data()` form a discriminated union: each one is a single variant, and you narrow it with an `is...` test before the matching `as...` accessor. In the Anthropic Java SDK's beta API:

```java
var listed = client.beta().sessions().resources().list(session.id());
for (var entry : listed.data()) {
    if (entry.isFile()) {
        var f = entry.asFile();
        System.out.println(f.id() + " " + f._type());
    } else if (entry.isGitHubRepository()) {
        var repo = entry.asGitHubRepository();
        System.out.println(repo.id() + " " + repo._type());
    }
}
```

Pair `isFile()` with `asFile()` and `isGitHubRepository()` with `asGitHubRepository()`, then read `id()` and `_type()` from the narrowed object.